When the model is the reader of an MCP tool's response, the text should be easy to read: headers and lists, dates a person can follow, a display name followed by its ID in parentheses, and no verbose metadata. When a program consumes the response, it needs all of the data under consistent field names. The SDK v2 guide for Node/TypeScript servers in Anthropic's mcp-builder skill assigns the first job to the Markdown format and the second to the JSON format.